**Marking the start and finish of a turn in a stream log**

A log viewer for Claude Managed Agents (beta `managed-agents-2026-04-01`) can bracket a simple turn using two status events from the server-sent events stream. Whatever the agent says arrives as `agent.message` inside that bracket. The opening event is `session.status_running`, and the closing one, with a `stop_reason` of type `end_turn`, is `session.status_idle`.

```
event: session.status_running
data: {"type":"session.status_running","id":"sevt_...","processed_at":"..."}

event: agent.message
data: {"type":"agent.message","id":"sevt_...","content":[{"type":"text","text":"I'll review..."}],"processed_at":"..."}

event: session.status_idle
data: {"type":"session.status_idle","id":"sevt_...","stop_reason":{"type":"end_turn"},"processed_at":"..."}
```